**Q: Budgeting question from finance: I heard Anthropic attached free credits to the Claude Security beta, capped monthly and ending with 2026. Have I got that right?**

You have. With the Claude Security public beta for Claude Enterprise customers, announced on October 21, 2026, Anthropic said organizations receive up to $25,000 in free usage credits each month for two months. The credits apply to usage through December 31, 2026. The $25,000 figure is an upper limit per month ("up to"), and the offer runs for two months rather than indefinitely. Anthropic's announcement also pointed to the offer's full terms, so check those before counting on the credits in a budget.